**Call me skeptical, but how would I know the agent's shell commands ran on my machine and not in one of Anthropic's cloud sandboxes?**

Have the agent leave evidence that identifies the machine. In a Claude Managed Agents (beta) session that targets your self-hosted environment, send this task: `Write the output of "uname -a" to hello.txt in your working directory.` Then read the file on the worker host, meaning the machine where your environment worker runs.

On Linux, with the worker started using `--workdir /workspace`:

```bash
cat /workspace/hello.txt
```

On macOS, with the worker started using `--workdir ~/workspace`:

```bash
cat ~/workspace/hello.txt
```

The file describes your own host's kernel, which shows that the tool calls executed there. Claude itself still runs on Anthropic's side and only requests those calls.